# Briefing: Recording Privilege and Recording Source Events in the Zoom Windows Template

**Subject.** `MeetingRecordingCtrlEventListener.cpp` is one of three C++ event listener templates in the Windows Meeting SDK reference of the partner-built Zoom plugin, which lives in Anthropic's knowledge-work-plugins GitHub repository. Its companions are `AuthServiceEventListener.cpp` and `MeetingServiceEventListener.cpp`. All three target Zoom Meeting SDK apps on Windows.

**Privilege events.** Recording privilege is the permission to record a meeting, and four methods in the template track it. Two take a boolean and translate it into words:

```cpp
void MeetingRecordingCtrlEventListener::onRecordPrivilegeChanged(bool bCanRec) {
    std::cout << "Recording privilege: " << (bCanRec ? "granted" : "revoked") << std::endl;
}

void MeetingRecordingCtrlEventListener::onLocalRecordingPrivilegeResponse(
    bool bAccept) {
    std::cout << "Local recording privilege " 
              << (bAccept ? "accepted" : "denied") << std::endl;
}
```

The other two print the status of a request, each with its own type. `onRecordingPrivilegeRequestStatus` takes a `RequestRecPrivilegeStatus`, while `onLocalRecordingPrivilegeRequestStatus` takes a `RequestLocalRecordingStatus`.

**Cloud recording.** `onCloudRecordingStatus(RecordingStatus status)` reports the status of cloud recording. It uses the same `RecordingStatus` type as the template's main `onRecordingStatus` handler but prints the value directly, with no switch statement.

**Customized local sources.** `onCustomizedLocalRecordingSourceNotification(ICustomizedLocalRecordingLayoutHelper* layout_helper)` covers customized local recording sources. The template's body prints "Customized local recording source notification" and makes no use of the `layout_helper` pointer.